**`attested_by` is always null in my Security posture results. Which scope am I missing?**

On the Compliance API endpoint `GET /v1/compliance/organizations/{organization_id}/security_posture`, the `attested_by` field, which names the person who made an attestation, is filled only for two kinds of key. One holds `read:compliance_user_data` along with `read:compliance_org_data`. The other holds `read:org_audit`.

If your key has only `read:compliance_org_data`, the request works but `attested_by` stays `null`. Swapping to a key that has only `read:compliance_user_data` makes things worse, because that key gets a 403. Even with the right scopes, the field is `null` when the person's account has been deleted or is being deleted, or when the endpoint does not return who attested for the organization.